**CDS MCP (Claude marketplace plugin)**

CDS MCP is a plugin listed in the Claude marketplace. It provides a Model Context Protocol (MCP) server for AI-assisted development of CAP applications. CAP stands for the SAP Cloud Application Programming Model, so a CAP application is a project built on that SAP model. The marketplace listing summarizes the plugin in one line: "Model Context Protocol (MCP) server for AI-assisted development of CAP applications."